A five-line memory file accepts insertion positions 0 through 5. If Claude asks for position 9 through the Claude API memory tool, the developer's handler should report the bad value along with the allowed range:

```text
Error: Invalid `insert_line` parameter: 9. It should be within the range of lines of the file: [0, 5]
```

The general rule is that the position falls between `0` and the file's line count, both included. It applies to the `insert_line` parameter of the `insert` command.